To pick a model for a geology field-notes tool, a researcher wants to benchmark as many Claude models as possible on one task: writing a script that looks up two hundred mineral samples and summarizes the outliers. Running the whole comparison on a single platform would keep the harness simple.

The task uses programmatic tool calling, in which Claude calls tools from code inside a code execution container. It is available through the Messages API with code execution tool version `code_execution_20260120` or later.

The Claude API gives the broadest field, with 19 supported models. These are three Fable, seven Opus, four Sonnet and one Haiku model, plus all four Mythos models: Claude Mythos 5.2, Claude Mythos 5.1, Claude Mythos 5 and Claude Mythos Preview. Google Cloud (Anthropic managed) and Microsoft Foundry (hosted on Anthropic) list 18, and Claude Platform on AWS lists 15.